Day AI's listing in the Claude marketplace on claude.com carries the tagline "Know everything about your prospects & customers with CRMx". The line sits directly under the product name, above the "Add to Claude" button. Below it, the listing describes Day AI as an AI-Native CRM (customer relationship management system) that turns emails, chats and meetings into richly-structured CRM data, and it names the tools that the Day AI Connector provides to Claude.